**Seeing a tool call's arguments and its result from a widget**

A widget in an MCP app, shown inline in chat inside an iframe, can learn two things about a tool call from the host: the arguments Claude supplied and the value the tool returned. For the arguments, the script assigns a function to `app.ontoolinput`. For the returned value, it assigns one to `app.ontoolresult`. These host-to-widget handlers belong to the ext-apps `App` class, as documented in the `build-mcp-app` skill of the `mcp-server-dev` plugin, whose example handles a result this way:

```js
app.ontoolresult = ({ content }) => {
  const contacts = JSON.parse(content[0].text);
  render(contacts);
};
```